Sofia, a machine learning researcher, wrote her Claude Code bottom bar in Python. It calls git through `subprocess` on every update, which is slow in her lab's large repository, and she wants to reuse recent results.

The Claude Code status line sends her script JSON on stdin, including `session_id`, which is stable within a session and unique across sessions. A Python script can join it to the temp directory and test the file's age:

```python
import json, sys, os, tempfile, time

data = json.load(sys.stdin)
session_id = data['session_id']

CACHE_FILE = os.path.join(tempfile.gettempdir(), f"statusline-git-cache-{session_id}")
CACHE_MAX_AGE = 5  # seconds

def cache_is_stale():
    if not os.path.exists(CACHE_FILE):
        return True
    return time.time() - os.path.getmtime(CACHE_FILE) > CACHE_MAX_AGE
```

The cache counts as stale when the file does not exist or its modification time is more than 5 seconds old. Sofia runs git only when `cache_is_stale()` returns true.